**Q: What happens to skills when the HIPAA configuration is applied to Claude Code (local mode) and Cowork (local mode)? Can everything be switched back on?**

Two of the three changes can be reversed. When the Primary Owner of a Claude organization applies that configuration:

- **Skills** turns off and stays off until an Owner turns it on.
- **User-created skills** turns off, so members can't create skills until an Owner turns it on.
- Members can't share skills with a group, and no setting turns that on.

Both reversible toggles are on the "Policy" tab of Organization settings > Plugins & skills. Keep in mind that skills, once turned on, are available but not covered under the organization's BAA.